**App proxied, shell not, on a Mac**

On macOS, the Claude Desktop on 3P app and its Claude Code engine can follow a proxy auto-configuration (PAC) script while the sandboxed shell, where task commands run, has no copy of it. A plain `http://` script address produces this split, because macOS blocks that download. Four kinds of host are exempt: private-network IPv4 addresses like `10.0.0.5`, loopback addresses, `.local` names and names without a dot. An address like `http://pac.example.com/proxy.pac` fits none of them, and the fix is an `https://` PAC script address.